**Q: I assumed Anthropic's four pre-built Agent Skills in the Claude API all do the same "create and edit" job on different file types. True?**

Only two of the four are described that way. Each Skill has its own stated capabilities:

| Skill | File type | What it does |
|---|---|---|
| `pptx` | PowerPoint presentations | Create and edit |
| `docx` | Word documents | Create and edit |
| `xlsx` | Excel spreadsheets | Create and analyze |
| `pdf` | PDF documents | Generate |

The PowerPoint and Word Skills match your assumption. The Excel Skill pairs creation with analysis, which suits a task like examining a spreadsheet's data. The PDF Skill is for generating PDF documents. Match the verb in your task to the Skill's stated capability when you plan a feature.